**The default value of `citations` on a `search_result`**

`citations` is an optional field on the Claude API's `search_result` block, and citations are off unless you turn them on. Setting `enabled` to `true` makes Claude attach citation references to those text blocks of its response that draw on the result. In the Messages API this works on every Claude model, such as `claude-opus-5-6`. All search results in a request need the same setting. Managed Agents requires `enabled` to be `true`, yet its `agent.message` events include no citations.

```json
{
  "type": "search_result",
  "source": "https://docs.company.com/setup",
  "title": "Setup Guide",
  "content": [{ "type": "text", "text": "Install the agent on each host." }],
  "citations": { "enabled": true }
}
```